**Mistaken for a prompt injection in a tool loop**

Text that arrives after tool results can look like injected instructions, and two Claude models may respond by ignoring it. Claude Sonnet 5.5 and Claude Haiku 5.5 can do so when a user's words are relayed in a system message at that point. With Claude Sonnet 5.5, the same can happen to instructions and reminders written by the operator (the application's developer) if they appear after each and every tool result. A changed value that the operator supplies, such as a mode the application has switched, can still be sent in a `role: "system"` message.